Months after a listing was rejected, someone asks Daniel why. His database stores only the word "blocked", and the rules file has been overwritten several times since.

The production advice in the Claude Cookbook guide "Content policy enforcement with Claude" prevents this gap. Rulesets, the JSON rules that Claude compiles from the written policy, stay immutable: a change is appended as a new version and never edited in place. For every review, Daniel records six things: the content, the extracted fields, the ruleset version, the context, the verdict and the trace (the engine's record of which conditions held). That record answers an auditor's "why?" months later. It also lets him replay history against a proposed ruleset before adopting it, since the rule engine re-evaluates stored extractions without calling a model.